**I want to run overnight agent jobs with batch processing. Async tools seem like a natural fit, right?**

They can't be combined. Batch processing isn't available with async tools, the Claude Messages API feature where you answer a slow call with `status: "running"` and send the real result later. In a batch, a request ends with an `errored` result if it has either of these:

- the wait tool, which Claude calls to pause until a result arrives
- `status` on a tool result

Merely declaring the wait tool in `tools` is enough to cause the error. Send async conversations as regular Messages requests, and leave both the wait tool and `status` out of anything you batch.